**Running Claude's suggestion apart from the conversation you're in**

To keep a fix that Claude proposed out of your present conversation in the Claude Desktop Code tab, give it a session of its own. A session launched this way from a local or SSH session inherits that session's environment by default, and the sidebar lists it beneath its parent. A different model, environment, worktree, or set of permissions has to be picked beforehand through the **Options** button. On the current layout, in local, SSH, and cloud sessions, the button that launches the work is **Start session**.